Your open connector review request is canceled, and its connectors have dropped back to **Test link only** or **Not approved**. In sign-up from your connector, the beta feature in which Claude presents a **Continue with Claude** dialog box as people add a connector, this outcome calls for a new request once the app's review is over. Its cause is a change to your live server's OAuth app that started a review.